**`admin`, `enforcement` and `pricing` in `gateway.yaml`**

`admin`, `enforcement` and `pricing` are the optional spend-related sections of the Claude apps gateway's configuration file, `gateway.yaml`.

- `admin` sets Admin API auth and retention for spend limits.
- `enforcement` sets whether spend limits behave fail-open or fail-closed.
- `pricing` holds contracted rates and a multiplier, which apply to the spend meter and to the cost figures developers see.

Any of the three that is omitted takes its defaults.